**Our Owner is making the MCP tunnel setup token on Monday, but I won't install until Thursday. Problem?**

With the default lifetime, yes. A setup token for a Claude Enterprise MCP tunnel expires after 1 day. Ask the Owner to select 7 days under **Expires in**, or to create the token closer to the install. It's created on the tunnel's page in claude.ai with **Create setup token** under **Setup tokens**, and it's shown a single time.

Whoever holds the token can add or revoke a certificate authority (CA) on the tunnel, so keep it protected for as long as it's valid. If you're supplying your own certificates, meaning your own server certificate or your own CA, the Owner skips this token altogether.